Amara's product manager asks at what point their Windows meeting app should warn people about a bad connection, and she wants a starting threshold. The Zoom plugin in Anthropic's knowledge-work-plugins repository offers one in its Meeting SDK for Windows service quality example. Inside the `onUserNetworkStatusChanged` callback, which delivers quality updates for all users, the example compares the `level` parameter with `Conn_Quality_Bad` and prints a warning when the check is true:

```cpp
// Alert user if quality is poor
if (level <= Conn_Quality_Bad) {
    std::cout << "[WARNING] Poor " << typeStr << " quality detected!" << std::endl;
}
```

Here `typeStr` holds "Audio", "Video", "Share" or "Unknown". The comparison depends on the order of the `ConnectionQuality` enum, which begins with `Conn_Quality_Unknown`, `Conn_Quality_Very_Bad` and `Conn_Quality_Bad`. All three satisfy the check, including the unknown status, while `Conn_Quality_Not_Good` and the better levels do not trigger the warning.